**Where TRES Finance report failures show up**

Reading only the GraphQL `errors` field can miss a failed TRES Finance export, since an HTTP 400 may leave it empty or absent and put the details in `error` / `error_type`. Reading only the HTTP code can mislead too, because a trigger that returns 200 may produce a report that finishes as `status: ERROR`. Success therefore needs both no `error` on the trigger and a report reaching `DONE`. The instruction to check both channels comes from `tres-report-create`, a skill in the TRES Finance plugin for Claude Code.